**Q: We use `--approve-harness` with `/claude-api hillclimb`. Can I treat that as a full lock, so that nothing can alter what my eval does?**

No, it is a change detector with limited reach. The eval runner in `/claude-api hillclimb` digests the harness files listed in `_state.json.harness_paths`, such as the runner script and the grader. It won't start if one differs from when you last ran it with `--approve-harness`. An unreviewed edit to a listed file therefore shows up as a stopped round instead of a silently different eval.

The gate sees only the files that it digests, so a change to an unlisted file goes undetected. The boundary itself is the session allowlist for the runner command. List every file that the eval command executes, and rely on the allowlist as the boundary.